**A resumed conversation where Claude waits on an abandoned job**

A user cancels a build, the application stops working on the conversation, and a day later the conversation is sent to the Claude API again. The build's async tool call still shows `running` as its latest result, because the API places no obligation on any call to end. Claude might now wait for output that will never be delivered. If the real outcome can still be sent, the call can stay open for it. Otherwise, the application should end the call early.